On his first week as a junior developer, Daniel is told to check whether the morning's build passed and to log a login problem that a tester found. He has Claude Code open and would prefer to ask in ordinary sentences instead of hunting through GitLab's menus.

With the GitLab plugin for Claude Code he can do that, provided the plugin is installed and authenticated with his GitLab account. From then on he works with his GitLab projects in natural language. The plugin's marketplace listing suggests four example prompts:

- "show me open merge requests in my project"
- "what's the status of the latest pipeline"
- "create an issue for the authentication bug"
- "list recent commits on the main branch"

The second prompt fits Daniel's build check, and the third fits the tester's bug.